**Q: My habit is to hit the left arrow twice after clearing my prompt, since Claude Code always wanted a confirmation before showing my agents. Is the double press still required?**

Not from Claude Code v2.1.337 onward. That release made a single press of `←` open agent view right after you empty the prompt or move through prompt history. Agent view is the research-preview screen that lists your background sessions and shows which ones are working, finished, or waiting on you.

Your habit matches the earlier behavior: before v2.1.337, you pressed `←` a second time to confirm in those two situations. If Claude Code still waits for that second press after you clear the prompt or step through history, you may be running an older version.